**I've just been handed our migration off Claude Enterprise. What should I be taking stock of first?**

For a move to Claude Desktop on 3P, meaning Claude Desktop on a third-party cloud provider, begin with an inventory of your Claude Enterprise organization. List the users, shared projects, skills your organization provides, and connectors in use. Add the access programs, restricted models, and custom roles you use today. Count the people who use the Claude Code CLI, and note which server-managed settings, cloud sessions, and claude.ai connectors they depend on.

Assign ownership in the same planning phase. Five areas each need one named owner: the cloud account, device management, identity, network, and communications and training.